Anthropic's low-code app-hosting platform is where the company steers internal, non-technical teams to host their apps. It does so through nudges at pull request (PR) time, according to Deputy CISO Jason Clinton's July 21, 2026 article on securing Anthropic's software development lifecycle. The purpose is to avoid the shadow IT that had traditionally plagued security teams.